A finance analyst keeps copying rows by hand from a cost table that a developer shared as a web page. She asks for a way to save the table as a spreadsheet file.

The page is a Claude Code artifact, a live page published to claude.ai (Pro, Max, Ultra, Team, and Enterprise plans). An artifact can offer viewers a file that the page generates, such as a CSV export of a table or a PNG of a chart. Viewers save it through a button or other control that uses the downloads capability claude.ai gives artifacts.

The developer asks for the control and the file format:

```text
Add a button that downloads this table as a CSV file.
```

Claude declares the downloads capability as part of publishing. People outside the organization whose only access is a public link can't use the control.